A developer moving a recipe-planning app to Claude Models on Google Cloud (Google managed), the offering Google operates as part of Agent Platform, wants to switch to Claude Sonnet 5.6. Her configuration helper appends a date to every model name, because the ID she used before had one.

She should drop that step for newer models. On this offering, the Agent Platform API model IDs for Claude 4.6 and later models carry no date suffix:

- **Opus:** `claude-opus-5-6`, `claude-opus-5-5`, `claude-opus-5`, `claude-opus-4-8`, `claude-opus-4-7`, `claude-opus-4-6`
- **Sonnet:** `claude-sonnet-5-6`, `claude-sonnet-5-5`, `claude-sonnet-5`, `claude-sonnet-4-6`
- **Haiku:** `claude-haiku-5-5`

With the Python SDK, she passes the plain ID as `model`, and the client moves it into the endpoint URL:

```python
from anthropic import AnthropicVertex

client = AnthropicVertex(project_id="MY_PROJECT_ID", region="global")
message = client.messages.create(
    model="claude-sonnet-5-6",
    max_tokens=1024,
    messages=[{"role": "user", "content": "Plan three dinners."}],
)
```